**Q: What does the `ant` CLI do if I mistype a profile name, or point at a profile I've logged out of? Does it quietly fall back to my API key?**

That depends on how you name the profile. In the latest version of `ant`, unless you pipe a key or token to the command, API requests follow these rules:

- **`--profile` names a profile that doesn't exist:** Requests fail.
- **`--profile` names a signed-out profile:** Requests fail if the profile holds no federation settings.
- **`ANTHROPIC_PROFILE` names a profile that doesn't exist:** Requests fail unless `ANTHROPIC_API_KEY` or `ANTHROPIC_AUTH_TOKEN` is set.

A typo after `--profile` therefore fails even with a key exported. The same typo in `ANTHROPIC_PROFILE` goes through on the exported key or token. Run `ant profile list` to check your profile names.